# Preflight checklist: permissions to confirm before scripting External Storage

Enterprise Frontier Safeguards (EFS) is in beta. Its customer-owned storage, called External Storage in the Admin API, is set up by registering a bucket, activating it, and attaching it to a workspace. Several failures come from access and approval rather than from the bucket, so confirm these items first.

- [ ] **The organization has EFS access.** Until it does, the setup requests return an error.
- [ ] **Every request sends the beta header.** Setup requests fail without it. Attach and detach fail with a different complaint, that `inference_data_privacy` isn't a valid field. If that message appears with access and the header both in place, contact your Anthropic account team.
- [ ] **An access token, if you use one, has the `org:admin` scope.** A token without it gets an error.
- [ ] **An Organization Admin has accepted the EFS and Enterprise Data Controls terms.** Check this before raising a `grant_required` error with your account team.
- [ ] **Anthropic's approval covers the target workspace.** Approval can be for the whole organization or for chosen workspaces only. Attaching outside it returns a 400 error with `error.details.error_code` set to `grant_required`, and nothing changes. Ask the account team to have the workspace approved, then resend. Register and activate can return the same code, but there the message concerns the organization, because those steps involve no workspace.
- [ ] **A fresh approval has had time to arrive.** It can take a short while to reach the API. Resend after an immediate `grant_required`, and contact the account team if it keeps happening.
- [ ] **You can tell the two approvals apart.** `approval_required` on attach is a different code. It relates to Anthropic's approval to turn off Anthropic Human Review.